A developer at a customer-support software company builds a capacity report showing how much traffic the Anthropic organization, and each workspace in it, is allowed. His first draft treats each reply as one complete report and reads it once.

That assumption can leave entries out. The rate-limit lists in Claude Platform's Admin API, `rate_limits` for the organization and `workspaces.rate_limits` for a workspace, support pagination. They should be paged like the other list endpoints. In the Python SDK (releases from August 26, 2026 on), iterating fetches more pages automatically:

```python
for item in client.beta.organization.rate_limits.list(model="claude-opus-5-6"):
    print(item)

for item in client.beta.organization.workspaces.rate_limits.list("wrkspc_..."):
    print(item)
```

The `model` filter is optional. Over raw HTTP, `GET /v1/organizations/rate_limits` and `GET /v1/organizations/workspaces/{id}/rate_limits` return one page per request, with cursor pagination for the rest.